Short on disk space, a video editor named Noor dragged a project folder from her Mac to an external drive. The folder was connected to a Claude session that runs in the cloud. Claude Desktop had offered to keep it connected after an earlier rename, but this time it stayed silent and Claude couldn't reach the files.

That prompt, available on macOS 14 or later, depends on where the folder is stored. Claude Desktop doesn't ask when the folder moved to another drive or volume, when it went to the Trash, or when its drive is disconnected. It also doesn't ask about a folder on a network drive or on a drive that isn't in a Mac format.

Noor's move to another drive falls under the first case. To use the folder again, she connects it to the session from its new location.